An `mcp_servers` definition for an authenticated server has four fields in the beta MCP connector of the Claude Messages API: `type`, `url`, `name` and `authorization_token`. The last one holds the OAuth access token you obtained for that Model Context Protocol (MCP) server:

```json
{
  "mcp_servers": [
    {
      "type": "url",
      "url": "https://example-server.modelcontextprotocol.io/sse",
      "name": "authenticated-server",
      "authorization_token": "YOUR_ACCESS_TOKEN_HERE"
    }
  ]
}
```

You complete the OAuth flow before calling the API and refresh the token as needed. The Authorization section of the MCP specification explains that flow in detail.